**The `app.kubernetes.io/component=gateway` label in connection checks**

The selector `app.kubernetes.io/component=gateway` picks out the gateway pods of a Claude Enterprise MCP tunnel stack deployed to Kubernetes in the `mcp-tunnel` namespace. Both connection-check commands use it. The first lists those pods, and the second reads the `tunnel-client` container's log and keeps only lines that contain `relay authenticated` or `at capacity`.

```bash
kubectl -n mcp-tunnel get pods -l app.kubernetes.io/component=gateway
kubectl -n mcp-tunnel logs -l app.kubernetes.io/component=gateway -c tunnel-client --prefix --tail=-1 |
  grep -E "relay authenticated|at capacity"
```

Run them in bash or zsh once the chart is deployed.